# Self-test: Claude Academy enrollments in the Admin API

These exercises concern `GET /v1/organizations/academy/enrollments`, which lists the Claude Academy course enrollments of a Claude Enterprise organization's members.

**1. A record has `"email_address": null` in its `actor`. How can the person be identified?**
The member has no verified email address. Look up `actor.user_id`, which is the ID that the Admin API's List members call also returns. Both fields belong only to `actor.type` `user_actor`, so check the type first, because Anthropic can add others.

**2. What does a `null` in `course_title` mean? And in `badge_issued_at`?**
A missing title means that the course isn't offered to your organization. When present, the title is in English. A missing badge time means that the member doesn't have the course's badge.

**3. A manager asks for average quiz scores and hours studied. Which fields supply them?**
None do. Enrollments omit scores, quiz attempts, time spent and progress through lessons.

**4. A key was cut short when it was pasted into a configuration file. Which error follows?**
A 401. The same status covers disabled keys, deleted keys and keys that aren't Enterprise Admin API keys.

**5. How do the 400 and the 403 differ?**
The 400, `this endpoint is not supported for this organization type`, concerns a key whose organization isn't Claude Enterprise. The 403, `Missing required scopes. Got: {scopes} Needed: {scopes}`, concerns a key that lacks the `read:academy` scope.

**6. Can the text of a 404 reveal its cause?**
No, the two 404 errors are the same. Either the key is for a parent organization, which is fixed with a key created in claude.ai in the organization whose enrollments you want, or the organization has HIPAA readiness enabled and can't use the endpoint.